**Access token for Zoom WebSockets: one of the standard `.env` keys?**

No. In the partner-built Zoom plugin for Claude, found in the GitHub repository anthropics/knowledge-work-plugins, the websockets skill puts `ZOOM_ACCESS_TOKEN` in a category of its own, called runtime-only values. It is the only variable listed there. The standard `.env` keys for Zoom WebSockets integrations form a separate list of four: `ZOOM_CLIENT_ID`, `ZOOM_CLIENT_SECRET`, `ZOOM_ACCOUNT_ID` and `ZOOM_SUBSCRIPTION_ID`. When you follow that skill, treat the access token as a runtime value and keep it apart from those four keys.